**The Manatal plugin's tools, compared by verb**

Every tool named in the Claude marketplace listing for Manatal, a recruiting plugin, begins with one of four verbs: create, get, add or list. Grouping the tools this way shows which records each kind of action reaches.

| Verb | Tools |
|---|---|
| create | `create_candidate`, `create_job`, `create_employer`, `create_organization`, `create_position`, `create_school` |
| get | `get_candidate`, `get_job`, `get_match` |
| add | `add_candidate_education`, `add_candidate_experience`, `add_candidate_to_job`, `add_candidate_note`, `add_contact_note`, `add_job_note`, `add_organization_note` |
| list | `list_candidate_educations`, `list_candidate_experiences`, `list_candidate_tags`, `list_candidate_notes`, `list_contact_notes`, `list_job_notes`, `list_match_stages`, `list_industries` |

The create group extends past candidates and jobs to employers, organizations, positions and schools. The get group is the smallest, covering a candidate, a job and a match.

Within the add group, four tools write notes, one each for candidates, contacts, jobs and organizations. Two more add education and experience to a candidate, and `add_candidate_to_job` connects a candidate with a job.

Several list tools mirror an add tool. Education and experience can be both added and listed, and the same is true of notes on candidates, contacts and jobs. Three other list tools cover separate subjects: `list_candidate_tags` for a candidate's tags, `list_match_stages` for the stages of matching, and `list_industries` for industries.